**Lab exercise: build the KMS key for a Claude Platform on AWS workspace**

*Goal:* use the AWS KMS console to create a key for customer-managed encryption keys (CMEK), the feature that lets a workspace use a key from your own AWS account.

*Have ready:* the workspace's region, access to the AWS account that hosts your organization, and your finished key policy. That policy grants access to the service principal `aws-external-anthropic.amazonaws.com` and contains this statement:

```json
{
  "Sid": "AccountRootAdmin",
  "Effect": "Allow",
  "Principal": {
    "AWS": "arn:aws:iam::<AWS_ACCOUNT_ID>:root"
  },
  "Action": "kms:*",
  "Resource": "*"
}
```

**Task 1: position yourself.** Work in the hosting account and set the KMS console to the workspace's region first. Then open **Customer managed keys** and click **Create key**.

**Task 2: check four settings** on the Configure key screen.

| Setting | Value |
| --- | --- |
| Key type | Symmetric |
| Key usage | Encrypt and decrypt |
| Advanced options > Key material origin | KMS |
| Advanced options > Regionality | Single-Region key |

**Task 3: label the key.** Enter an alias, for example `anthropic-cmek`.

**Task 4: pass two screens without selecting anyone.** Under Define key administrative permissions, pick no administrators, since the policy already hands your AWS account full admin control. Under Define key usage permissions, pick no key users and enter nothing in **Other AWS accounts**, since the policy already covers the required access.

**Task 5: install the policy.** On Edit key policy, click **Edit** and put your policy in place of the entire text. Click **Next**, then **Finish** on Review.

*Check your work:* the key appears in the workspace's region, and you have copied its ARN from the key's page for the person who will add it in the Claude Console.